`user_profile_cleared` is an HTTP 400 code that the Claude API's Update Workspace endpoint places in `error.details.error_code`. It means that an earlier delete of a user profile removed that profile from the Workspace, and a user profile can't be attached to that Workspace again. The way forward is to create a new Workspace for the user profile.